**The related-skills-surfacer skill: purpose and limits**

Anthropic's claude-for-legal GitHub repository contains a plugin called legal-builder-hub, which handles discovery and installation of community legal skills. One of its skills, `/related-skills-surfacer`, starts from a simple premise: the community might already have built the thing a user is about to build. The skill looks at recent activity in other plugins, checks whether a community skill relates to that work, and mentions it once, briefly and without intruding.

Two routes lead to the skill running. A user can invoke it directly, or it can be wired into other plugins through a Stop hook. The hook route requires each sibling plugin to declare a Stop hook that calls the skill, and that wiring is not present by default. Where the hooks have not been declared, the skill has to be invoked directly.

Restraint runs through the instructions. Claude is told to surface a community skill only when the match is strong. In the skill's words, "Weak matches are noise. Better to surface nothing than to annoy." When no strong match exists, the instruction is to stay silent: no output at all, and no announcement that nothing was found.

The skill also lists three things that it does not do. It does not install anything. It does not interrupt a task in progress, because surfacing happens at the end of a task and not in the middle. And it does not nag: each community skill gets one mention, ever.